**We've built multi-agent systems before. Assuming the subtasks can run concurrently, what else should stop us from going parallel?**

Anthropic's "Building Effective AI Agents" guide names three conditions that concern coordination and combining results. Don't use parallel patterns when the agents can't reliably coordinate changes to shared state or external systems while running simultaneously. Skip them too when there is no clear conflict resolution strategy for handling contradictory results from the agents. The third warning is about result aggregation, the logic that merges the agents' outputs: if that logic is too complex, or if it lowers the quality of the results, the guide advises against a parallel design.